People who want to specify every detail of a recurring Claude job themselves can enter its name, its prompt, its approval mode, and how often it runs (for example hourly, daily, weekly, on weekdays, or manually), optionally adding a model and a working folder, and then save. These fields for a Claude Cowork scheduled task appear under **New task > Set up manually**. That menu is on the **Scheduled** page, found in the left sidebar, under **Explore**, or at claude.ai/scheduled-task when neither shows it.